**The Organizations page as a place to find organization IDs**

The **Organizations** page in the Claude for Government tenant admin portal shows the ID of each active organization. Those IDs help after a tenant usage key (beta) receives a `too_many_organizations` error from the Analytics API, which means that the request covered more than 500 organizations. Copy up to 100 IDs from the page into `organization_ids[]`, the parameter that reads only the named organizations, and send the request again.